In an Agent SDK session, a non-interactive `-p` run, or the chat panel of the VS Code extension, having bypass permissions available doesn't loosen Claude Code's plan mode. No interactive terminal is present in these settings, so the restrictions of plan mode stay in place. What you can do there is make `bypassPermissions`, the mode that disables most prompts and safety checks, an option to select later. The flag for that is `--allow-dangerously-skip-permissions`.